**Binder Gauntlet: time estimates**

The Binder Gauntlet guide for de novo miniprotein binder design estimates half a day to a day for tool installation, done once by a compute administrator. A first run on the public sample target takes about an hour of session time on one local GPU, or nearer two on a cluster, where each step waits to schedule. Controls and the held-out check use about one GPU-hour in total, within that session time. The user's own reading, scoring and hand checks take two to three hours. A serious run on the user's own target takes a working day of session time and a day of review.